**Does streaming need WebSockets or a separate Claude endpoint?**

*I assumed I'd have to open a WebSocket to get partial output from Claude. I'm calling the Messages API over plain HTTP with no SDK. What am I missing?*

Streaming on the Claude Messages API runs over server-sent events (SSE), and you switch it on with one field. Add `"stream": true` to the same request you already use to create a Message. The response is then delivered incrementally as a series of SSE events instead of one finished body.

Plain text isn't the only thing that comes through this way. The stream carries deltas, meaning incremental updates, for text, for tool use, and for thinking.